Checking whether the single-loop version of the made-up Tamberwick Home support agent holds up against the original means putting both systems through one eval and then comparing the two runs. The original is run as variant `baseline` (not repeated when that run already exists), and the `single_loop` app is run as variant `single`, each with two reps:

```bash
python3 evals/run_eval.py --variant baseline --reps 2            # skip if you ran it above
python3 evals/run_eval.py --variant single --app single_loop --reps 2
python3 ../../skill/scripts/compare.py .claude/hillclimb/support-desk baseline single
```

This procedure comes from `RUNBOOK.md` in the support-desk example of the anthropics/single-agent-loop-kit GitHub repository.